**Status has read "Active" all week. Can I report the bucket as working?**

*Weekly ops summary. No change in the Console, and `healthy` is `true`, so I was going to mark our EFS storage green.*

A steady status isn't enough evidence. Anthropic checks in-use customer-owned buckets for Enterprise Frontier Safeguards (EFS, in beta) once a day, and that check can be inconclusive. When it is, the status and the last-checked time both stay where they were, even if the bucket has stopped working.

The Admin API behaves the same way for Amazon S3 buckets: `healthy`, which records whether the latest check passed, can remain `true` after a failure. Before you mark an S3 bucket green, confirm that new objects arrive under `slab/` or `safeguards-data/slab/` while requests are being sent.